**Q: Where in the finished brand guidelines do I actually see the confidence ratings, and will it tell me why something scored lower?**

The guideline-generation skill of the Brand Voice plugin, a Tribe AI plugin for Claude Cowork, instructs Claude to put the rating next to each section header:

```markdown
## Voice Attributes (Confidence: High)
[content]

## Tone Matrix (Confidence: Medium)
[content — note: no official social media guidelines found, tone inferred from email patterns]
```

Sections rated Medium or Low are also meant to include a brief note on why confidence is limited and what would raise it. In the Tone Matrix example above, the note says no official social media guidelines were found and that tone was inferred from email patterns.